**Building a per-role cost report for a Managed Agents team. Which fields give me model, output tokens and cost per thread?**

Each thread from `client.beta.sessions.threads.list` (Python SDK, beta) exposes `thread.agent.model.id` for the model, `thread.usage.output_tokens` for output tokens and `thread.usage.list_cost` for cost, whose `amount` is in cents:

```python
threads = list(client.beta.sessions.threads.list(session_id, betas=BETAS))
for t in threads:
    role = "orchestrator" if t.parent_thread_id is None else "worker"
    cost = float(t.usage.list_cost.amount) / 100
    print(role, t.agent.model.id, t.usage.output_tokens, f"${cost:.2f}")
```

`BETAS` holds the beta flags. For the workers' share of input, total each thread's input (`input_tokens`, `cache_read_input_tokens`, and the 5-minute and 1-hour writes under `cache_creation`, which is `None` without cache activity). Then divide the workers' sum by the workers' sum plus the orchestrator's total.